**Postmortem: 400 errors on the first day with Claude Fable 5.2**

This is an illustrative incident review for a team that builds spreadsheet analyses with the Claude API.

**Summary.** The team changed its model ID to `claude-fable-5-2` and deployed with no other edits. Part of the traffic began failing with 400 errors, and the change was rolled back.

**Cause one: forced tool use.** The extraction step set `tool_choice` to the type `tool`, and the routing step set it to the type `any`. Both types force tool use, and Claude Fable 5.2 answers either with a 400 error. The team removed both settings.

**Cause two: sampling parameters.** A shared request helper attached `temperature`, `top_p` and `top_k` to outgoing calls. Claude Fable 5.2 rejects some values of these parameters with a 400 error. The guidance for this model is to omit all three, so the helper now drops them.

**A related finding.** The service's internal configuration had a "skip thinking" switch for simple jobs. Claude Fable 5.2 has nothing for that switch to control. Adaptive thinking, in which the model decides how much to think, is its only thinking mode, and it cannot be turned off. The switch was deleted for this model.

**Process gap.** Nobody had read the Claude Fable 5.2 migration guide before the deploy. It lays out what changes for teams that arrive from Claude Fable 5.1 and for teams that arrive from a Claude Opus model. This service came from a Claude Opus model, so the guide covered its case. Reading it is now a required step before the second rollout.